**Question-and-arrow lines in Agent Skill instructions**

A request about a document might mean producing something new or changing something that already exists, and the steps differ. An Agent Skill on Claude Platform can settle that question before any work starts. The author opens the procedure with a step that identifies the modification type. Beneath it, "Creating new content?" points with an arrow to the "Creation workflow", while "Editing existing content?" points to the "Editing workflow", both written below in the same instructions. Guiding Claude through a decision point in this manner is called the conditional workflow pattern.